**Q: Can Doppel's AI vendors train on customer data? And what certifications does Doppel have?**

They cannot, and the ban is written into contracts on both sides. Doppel, the social engineering defense platform that uses Claude models, has a customer agreement that bars any third-party AI provider from training on customer data. Doppel's own agreements with those AI providers also prohibit this use. As for certifications, Anthropic's case study on Doppel states that the company holds SOC 2 Type II along with three ISO certifications: ISO 27001, ISO 27701 and ISO 42001.